**Q: How does the PaidSync plugin for Claude decide that one of my TikTok ads is getting stale?**

In the TikTok Ads Skills by PaidSync.ai plugin, the `tiktok-creative-fatigue` skill looks for ads that are wearing out by setting each ad's first half against its second half. The two halves are compared on CPM, CTR (destination), frequency and cost per result. One more measure depends on where the data comes from: working from exports, the skill also compares hook rate, which here refers to 2-second and 6-second views.